**Are sessions isolated in a webhook-triggered self-hosted Managed Agents worker?**

*Each webhook delivery is its own request, so I took it that every session gets its own files. Correct?*

That isn't how Anthropic's sample webhook handler for self-hosted Claude Managed Agents workers (beta) behaves. It runs all claimed work items in a single process, and items from separate deliveries run at the same time. Those sessions see one filesystem, including the `/workspace` working directory and `/mnt/memory`.

Isolation therefore needs attention if your sessions attach the same memory store. For stronger separation, there is a sandbox-per-session pattern, in which a poller launches a fresh sandbox for every claimed session. It suits cases that need a fresh filesystem, resource limits, or per-session network controls, and the Python, TypeScript and Go SDKs support it.